Select Pro and Max Claude Code users were the first group given access to a new kind of project in which Claude scopes a request, runs parallel threads, reviews, and assembles the outcome. The announcement from Anthropic came on September 17, 2026, labeled the release a beta, and stated that additional users would join over the week that followed. This release was the redesigned version of Claude Code projects.